**Two engineers on my team are deadlocked: one wants webhooks for our Claude ticket router, the other wants scheduled fetching. How do we break the tie?**

Check what APIs your support ticketing system provides, because the choice depends on them. Push-based routing relies on the ticket system sending webhook events to your routing service. Pull-based routing relies on your code being able to retrieve the latest tickets from it on a schedule. If the system supports just one of those, the argument is over. Should it support both, compare the trade-offs: push is more web-scalable and needs a public endpoint, whereas pull is easier to implement and is sensitive to how often you pull.